Extra guest passes are part of Claude's Holiday 2026 promotion: Max subscribers get 1 and Ultra subscribers get 2, and they arrive over the first few days. A subscriber must have subscribed for at least 31 days, pay on the web, and not be billed in the EU, UK, Switzerland, Norway, Iceland, Liechtenstein, South Korea, Brazil, Israel, India or Indonesia. Canceling and buying again starts the 31 days over. Moving from Pro to Max or Ultra during the offer brings that plan's extra passes too. Each pass gives a friend new to paid Claude 7 days of Pro.